**Claude Opus 4.7 and fast mode**

Claude Opus 4.7 no longer accepts fast mode requests. Anthropic's claude.com changelog reported that, when fast mode came to Claude Opus 5, fast mode requests sent to Claude Opus 4.7 began returning an error. The model itself remains usable, because Claude Opus 4.7 still works at standard speed. The error applies to requests that ask for fast mode on that version.